**Is there an Anthropic webinar showing how their own marketers use Claude Cowork day to day?**

Yes. Anthropic offers an on-demand webinar titled "How Anthropic's marketing team uses Claude Cowork." Austin Lau, who works in growth marketing on Anthropic's growth team, explains how he decides which work belongs in Claude Cowork and which belongs in chat. He then demos three of the workflows that he runs in Cowork every week: a morning briefing, a Google Ads search term audit, and a live reporting dashboard. Emily Holman of Anthropic's product marketing team is the webinar's other featured speaker.